Certifying an AI impact assessment has legal consequences: it turns into the company's record should a regulator or affected party ask how a use case was assessed. For that reason, a user listed as Non-lawyer under `## Who's using this` in the plugin's CLAUDE.md is to be asked about attorney review before Status: APPROVED is marked. Claude is instructed not to continue without an explicit yes. Only certification triggers the check, and a DRAFT prepared for attorney review is exempt. This gate is part of aia-generation, a skill in the ai-governance-legal plugin from anthropics/claude-for-legal.